An engineer at an energy utility maintains an internal security dashboard that displays the Security posture of the company's Claude Enterprise organization. Its Enterprise Admin API key holds `read:compliance_org_data`, the Compliance API scope that reads Security posture. Colleagues now want each Security posture attestation to show the person who made it.

Reading who made an attestation takes more than that one scope. A key can do it in either of two ways:

* It holds `read:org_audit`, the read-only scope for security audits.
* It holds both `read:compliance_user_data` and `read:compliance_org_data`.

Either way, the key reads that detail only where the endpoint returns it for the organization, so the dashboard should handle its absence. For this dashboard, the second route means a key with `read:compliance_user_data` selected next to the existing scope. Compliance API scopes work only while the Compliance API is on.